If a tool in Claude's Microsoft 365 connector still works after an administrator revoked a permission in Microsoft Entra, a different approved permission may be covering that tool. One permission going away doesn't guarantee that the tool stops. Outlook search shows the pattern: a tenant can revoke `Mail.Read` and find that Claude can still search Outlook, because `Mail.ReadWrite` remains approved.